**Q: nginx logged `499` on a Zoom Scribe fast-mode call, but my app later logged a 200. I think the transcription actually worked. Correct?**

Correct. The Scribe troubleshooting guide in the Zoom plugin from anthropics/knowledge-work-plugins says that if nginx access logs show `499` while app logs later show `zoom_request_finished status: 200`, the transcription succeeded and only the browser-side request path was lost.

To make that call reliably, the guide recommends request-level logging of the file name, file size, mime type, upstream elapsed time, and the response payload size and top-level keys. With those fields you can tell whether the origin, meaning your backend, completed successfully while the browser or edge timed out.